An identifier starting with `wrkspc_` is a workspace ID, and it is the wrong value to use when naming workspaces in the AWS KMS key policy of a customer-managed encryption key (CMEK). Anthropic gives each workspace a second identifier, a UUID meant for encryption, and the policy can name workspaces by that one. The UUID is called the compartment ID.